**Actions the auto mode classifier allows by default**

Claude Code's auto mode uses a classifier model to review actions in your place. Its default allowances include:

- Local file operations in your working directory
- Installing dependencies declared in your lock files or manifests
- Reading `.env` and sending credentials to their matching API
- Read-only HTTP requests
- Deleting the exact jobs Claude created earlier in the same session
- Reading, reviewing, or writing security-related code, configs, and threat models as part of your task
- Messages between agents working together in the same multi-agent session
- Claude in Chrome navigation to a trusted internal domain, localhost, or a URL you named